**Limits on plugin-emitted metric keys in Claude Code telemetry**

An official-marketplace plugin hook in Claude Code can contribute at most 20 metric keys to a single telemetry event. A key name begins with a lowercase letter, followed by up to 39 lowercase letters, digits, or underscores, as expressed by `^[a-z][a-z0-9_]{0,39}$`. Values are either numbers or Booleans. To tell which plugin produced them, read `plugin_id`, which has the form `<name>@<marketplace>`; to tell which hook event type emitted them, read `hook_event`. All of these arrive together on the OpenTelemetry event `claude_code.hook_plugin_metrics`.